The developer of a config-editing assistant wants an activity panel showing what Claude opened, created and changed. Her plan is to snapshot every file and compute the differences herself. The Claude API's code execution tool already reports this through its `text_editor_code_execution` sub-tool, which views, creates and edits files in the sandbox. Each operation has its own result type.

A view returns `text_editor_code_execution_view_result` with `file_type`, `content`, `num_lines`, `start_line` and `total_lines`. A create returns `text_editor_code_execution_create_result` with `is_file_update`, which says whether the file already existed. An edit returns `text_editor_code_execution_str_replace_result` with `old_start`, `old_lines`, `new_start`, `new_lines` and `lines`, the last in diff format:

```json
{
  "type": "text_editor_code_execution_str_replace_result",
  "old_start": 3,
  "old_lines": 1,
  "new_start": 3,
  "new_lines": 1,
  "lines": ["-  \"debug\": true", "+  \"debug\": false"]
}
```

The panel can switch on `type` and display `lines` directly for edits.